Once specialist subagents are folded into one loop, product teams still need a way to add their expertise. Anthropic's answer is that they own skills and tools in place of whole agents, with the agent drawing domain reasoning from knowledge bases, skills and MCP tools. Anything new among skills, tools and evals is vetted before release by a small central team, which also holds the system prompt and answers for end-to-end quality. This is how Anthropic's October 2026 guidance on folding subagents describes multi-team contribution to a single agent.